**Q: I had the Claude Science desktop app on my laptop last term and now I can't use it. Is there a new installer somewhere?**

There is no new installer to look for, because the standalone Claude Science desktop app has closed. Claude Science has moved into Claude, and you use it by turning it on there. Since you worked in the desktop app before, you can bring that work along: go to claude.ai/move-claude-science to add your work to Claude. Anthropic also has a migration FAQ for people coming from the old app.